An infrastructure engineer wants to walk into a one-on-one able to answer three questions: what got done, where his time with Claude Code went, and how to say it without sounding inflated. A report from the Receipts plugin is organized around those same three needs. "What you shipped" lists files and lines touched, the commits carrying that work, and PRs opened. "By project" shows sessions, active days, and each project's share of his usage. "Framing for a manager" explains how to present the first two parts without overclaiming. He gets all three by running `/receipts`, which covers the last 30 days unless he asks for another window.